Fatima has a working client that controls a browser for her library's catalogue tools. She wants Claude to drive it and to know which tabs are open, and she has been looking for a method to override that reports them.

In the Anthropic TypeScript SDK's beta browser toolset (`browser_toolset_20260801`), that report is `browserState`, a required constructor option rather than an overridden method. Her driver extends `BetaAbstractBrowserToolset20260801` and passes it to `super`:

```ts
export class MyBrowser extends BetaAbstractBrowserToolset20260801 {
  protected backend: Backend;

  constructor(backend: Backend, options: Omit<BetaBrowserToolsetOptions, 'browserState'>) {
    const tabs = () =>
      backend.tabs().map((t) => ({ tab_id: t.id, title: t.title, url: t.url, active: t.active }));
    super({ ...options, browserState: () => ({ tabs: tabs(), state_changes: backend.drainChanges() }) });
    this.backend = backend;
  }
}
```

Each tab is reported as `{ tab_id, title, url, active }`. `Backend`, `tabs()` and `drainChanges()` stand for Fatima's own client. Spreading `options` passes along caller settings such as `urlPolicy`.